# Close reading: what makes a design spec concrete for Claude Opus 4.8

Claude Opus 4.8 keeps returning to one default visual style, and that style is a poor match for enterprise apps, healthcare, fintech, dev tools and dashboards. Because the default persists, it takes one of two reliable approaches to move it: let the model propose options ahead of building, or hand it a concrete alternative. This page studies the second through Anthropic's sample brief, a desktop landing page for a supplement brand named AEFRM.

**The mood is described as a range of tones.**

```text
The visual direction should come from a cold monochrome atmosphere using pale silver-gray tones that gradually deepen into blue-gray and near-black, similar to a misted metallic surface.
```

**The reach of that mood is stated.**

```text
Use this tonal system across the full page instead of introducing bright accent colors.
```

**Layout is named part by part.** The brief requests clear horizontal sections, a centered max-width container, a 4px corner radius on cards, buttons, inputs and media frames, and generous margins around each section.

**Type gets a shape and a spacing.** It calls for a square, angular sans-serif with wider letter spacing than usual, above all in headings and navigation.

**Color has a boundary of five values.**

```text
Color palette should stay within this range:
#E9ECEC, #C9D2D4, #8C9A9E, #44545B, #11171B.
```

Compare these lines with "don't use cream" or "make it clean and minimal." Generic wording of that kind tends to push Claude Opus 4.8 onto some other fixed palette, with no gain in variety. The AEFRM brief says what to build, and Claude Opus 4.8 follows explicit specs precisely, which is why the approach is dependable.